**New to the Claude Agent SDK: how do I tell the agent which folder to work in?**

Set the `cwd` option on `ClaudeAgentOptions`. It points the agent at the directory it should work in, such as a source tree you want analyzed. In Python, the Claude Cookbook vulnerability detection agent keeps the target folder in a `pathlib.Path` named `TARGET_DIR` and converts it to a string:

```python
options = ClaudeAgentOptions(
    cwd=str(TARGET_DIR),
    allowed_tools=["Read", "Grep", "Glob"],
    disallowed_tools=["Bash"],
)
```

There, `cwd` aims the agent at the folder holding the small C test program with planted bugs. The notebook also keeps Claude Code's default system prompt through the `claude_code` preset, and that prompt already tells the agent its working directory.